**Learning prompt engineering for Claude: two formats**

Someone who wants prompt engineering concepts taught with examples is served by the tutorial on GitHub, while someone who prefers a lighter-weight version can use the one delivered in Google Sheets. The two differ in weight and in delivery method. Both tutorials were listed as of July 2, 2024, in the evaluation set of the Claude Cookbook's retrieval augmented generation (RAG) guide.